The project or project tag filter limits a Usage and Cost Analytics API report to the rows for one claude.ai project or one code, such as the `cost_code` value `CC-4410`. Add it to the request you already use for the full report by project and project tag. A filtered request can cover up to 31 days. Grouping by project and by project tag is in beta, for Claude Enterprise organizations with access to project tags.